A startup founder has finished one project with a contract developer and spotted a copywriter he would like to approach for the next. He asks whether Claude's connection to his hiring platform can only look things up or whether it has tools that do something.

The Upwork plugin for Claude includes tools named for actions as well as for lookups. Among them are:

```
upwork__invite_freelancer
upwork__end_contract
upwork__boost_profile
upwork__confirm_draft
upwork__confirm_attachment_upload
```

Two of these names line up with the founder's errands: `upwork__invite_freelancer` with approaching the copywriter and `upwork__end_contract` with closing out the developer's contract. The others are named for boosting a profile, confirming a draft and confirming an attachment upload. According to the plugin's listing, Claude handles the drafting and matching, while hiring, contracts and payments stay on Upwork.